**Reading the Go parameter types in Claude Managed Agents**

Anthropic's Go SDK exposes Managed Agents under `client.Beta`, and its parameter structs use three ways of writing a value. Recognizing them makes the long type names easier to read.

The first is a plain Go value. In `anthropic.BetaAgentNewParams`, which describes a new agent, `Name` is an ordinary string such as `"Coding Assistant"`. In `anthropic.BetaSessionNewParams`, which describes a new session, `EnvironmentID` is likewise an ordinary string holding the ID of an environment that already exists, usually written as `environment.ID`.

The second is a value wrapped in a helper. The agent's system prompt is written `System: anthropic.String("You are a helpful coding assistant.")`, and the session's title is written `Title: anthropic.String("Quickstart session")`. The model is a small struct instead: `Model: anthropic.BetaManagedAgentsModelConfigParams{ID: "claude-opus-5-6"}`.

The third is a union, a struct whose name ends in `Union` and in which a field beginning with `Of` selects the variant. The agent's `Tools` field is a slice of `anthropic.BetaAgentNewParamsToolUnion`. Setting `OfAgentToolset20260401` to a pointer to `anthropic.BetaManagedAgentsAgentToolset20260401Params` gives the agent the agent toolset. That struct has two parts: `DefaultConfig`, which carries settings such as the permission policy, and `Configs`, a slice of `anthropic.BetaManagedAgentsAgentToolConfigParamsUnion` with one entry per tool being configured.

Async tools on a session follow the union pattern too. The variant is `OfEnabled`, and its value is a pointer to an empty struct:

```go
// a field of anthropic.BetaSessionNewParams
AsyncTools: anthropic.BetaManagedAgentsSessionAsyncToolsParamsUnion{
    OfEnabled: &anthropic.BetaManagedAgentsSessionAsyncToolsEnabledParams{},
},
```